**Interview versus Debrief in the recruiting-pipeline skill: what's the difference?**

They are consecutive stages with different jobs. The `recruiting-pipeline` skill, part of the human-resources plugin in Anthropic's anthropics/knowledge-work-plugins repository, describes Interview as on-site or panel interviews and lists structured evaluation as its key action. Debrief comes directly after it and is described as the team decision, with "Calibrate feedback" as the key action. Put in sequence, the candidate is evaluated in a structured way at Interview, the third of six stages, and the team calibrates its feedback and decides at Debrief, the fourth.